"Configuration-created" is the label that the Claude Security plugin's Early Reachability Audit gives an authentication boundary whose existence depends on configuration, as when authentication is optional or off by default. For such a boundary the audit reports measurements twice. One set is taken under the default configuration. The other is taken under the boundary-maximizing configuration, which is the one that enables the strongest authentication the program supports.